**So I saved `QuickStart.java` in `src/main/java/` for my first Claude call, and I went with a `pom.xml` because my team uses Maven. A colleague's notes just say `gradle run`. What do I type instead?**

For the Claude API Java quickstart under Maven, compile and execute in one command, naming the main class:

```bash
mvn compile exec:java -Dexec.mainClass=QuickStart
```

Your colleague's command is the Gradle equivalent:

```bash
gradle run
```

The Gradle version is shorter because its `build.gradle.kts` already declares `mainClass = "QuickStart"` in the `application` block, whereas the Maven command supplies that name through `-Dexec.mainClass`. Either way, you need JDK 25 or later and your chosen build tool on your `PATH`.